Years of invoices and supplier spreadsheets sit in one folder on the computer of Lena, who owns a bakery. She wants Claude Cowork to refer to that material across many related tasks.

Lena can build a project around it with the "Use an existing folder" option. She opens Projects in the left navigation panel, clicks "+" (or "New," if shown), picks "Use an existing folder," and selects the folder that will serve as context for the new Cowork project. She then names the project, chooses where to save it on her computer, adds instructions, attaches any additional files, and clicks "Create."

On Team and Enterprise plans without Chat and Cowork unified, a project made this way stays on that computer and isn't saved to the Claude account.